**`HTTP 503 Service Unavailable` just appeared in my MCP tunnel client log (Claude Enterprise). Do I need to write retry logic or issue fresh credentials?**

Neither. The tunnel client retries by itself, so wait for it to do so. The same advice covers the message `authentication service unavailable`. Despite that wording, a new token doesn't help with either message.

Make sure you're reading the right log, though. A 503 from the setup component, which logs `init failed` with the cause, is handled differently: you run setup again later with the same token. And if the tunnel client's status is `HTTP 401 Unauthorized` instead, that one does call for checking the token's status on the tunnel's page and replacing the connect token.